To get past a string of permission errors, Beatriz is tempted to hand the Editor role to the Google Cloud identity that her self-hosted Agent Proxy for Claude Code uses, and to list Secret Manager among the entry's hosts while she's at it.

Both moves break the limits for the proxy's cloud identity, on AWS as well as Google Cloud. By default, sessions can make whatever calls the identity is permitted on the hosts its secrets file entry lists, secret reads and writes included. For that reason the identity must not hold Owner, Editor, or administrator-level roles or policies, nor rights to manage IAM. It gets read access to the secrets the proxy reads and to no others, and secret stores and other risky hosts stay out of the entry. Beatriz applies these limits before she adds the entry.